Priya owns the Team plan for a customer support agency whose agents lean on extensions in Claude Desktop all day. She has a free hour on Tuesday at eleven and plans to lock down extensions then.

She should consider off-hours instead. The feature she is setting up is the desktop extension allowlist, available to Owners and Primary Owners of Team and Enterprise plans. Once it is enabled, the Claude desktop app turns off installed extensions that aren't on the list, so agents' extensions can be turned off while she is still adding entries. Doing the setup off-hours minimizes that disruption. Extensions installed from the in-app registry turn back on after she adds them, the next time the app checks the allowlist. Extensions installed from a file stay off.